**What are the limits on risk detection?**

*Before I roll this out on self-hosted Claude Managed Agents: how far back does it look, does it cover everything, and is there a ceiling on cost?*

Risk detection, which checks the sessions of agents you select and flags risky ones, has three limits.

1. **Age.** Reviewed sessions are at most 28 days old.
2. **Size.** Checks skip very large sessions, so coverage isn't total. An unflagged session of that kind may simply not have been reviewed.
3. **Spend.** The limit is $2,000 USD a day at list prices.

To see what an individual check cost, you need the `admin` role. People with `developer` or `user` can run a check but can't view its cost.